Only the buyer may send something to a supplier, award the business or place an order. Drafting, tracking, computing and recommending are the tasks left to Claude, which is also barred from closing on a supplier who has gone quiet. This split, in which the person sends each email and makes the call, is the rule laid down by `supplier-quote-request`, the Claude for Manufacturing skill for requesting quotes from suppliers.